An internal auditor at a logistics firm is preparing a quarterly review of how staff use AI tools. Her company is on Claude Enterprise, and she has noticed that many employees start Cowork sessions from a browser or from their phones. She wants to know whether those sessions can be part of her review.

Since August 3, 2026, they can, in beta. On that date Anthropic announced that Claude Enterprise organizations can retrieve transcripts of Cowork sessions that were started on claude.ai web or mobile. The transcripts come through the Compliance API, and Anthropic's stated purpose is to let compliance teams include these sessions in their audit process.

Two conditions apply to her case. The organization must be a Claude Enterprise organization, which hers is, and the capability is in beta. The announcement covers sessions that start on claude.ai web or mobile.